**Briefing: what the role lookup says about control and timing**

Administrators who review RBAC Roles through the Anthropic Terraform provider, currently in public beta, can answer several questions with the `anthropic_beta_rbac_role` data source.

*Can our administrators edit or delete this role?* Check the `source` attribute, which tells a built-in role from a custom one through its nested read-only attributes. If the role is marked `built_in`, Anthropic provisions it, and changing or deleting it is beyond the reach of the organization's administrators. If it is marked `custom`, those administrators are able to change it and to delete it.

*The role is not built-in. Does that make it custom?* Not necessarily. Further values of `type` may be added, so logic that files every role lacking `built_in` under `custom` is unsafe. A review should confirm that a role is `custom` before treating it as one that administrators can change or remove.

*When did the role come into existence?* Read `created_at`, a String holding an RFC 3339 datetime for the moment the RBAC Role was created.

*When was it last updated?* Read `updated_at`, which uses the same RFC 3339 datetime string format and marks the latest update to the RBAC Role.

Each of these attributes is read-only, so the data source reports the role's kind and dates without offering a way to set them.